What a new hire should read and achieve early on comes down to three things: the role's relevant standard operating procedures (SOPs), sequenced for reading and pulled from material the business has already written; safety and compliance training, listed with the deadline for it; and a goal for the first week, put in concrete terms. In Anthropic's Small Business plugin, the hiring-screener skill collects these under the learning group of its onboarding checklist.